If Claude leaves out a required argument such as `location` when calling a client tool through the Claude API, the conversation can carry on from there. Tell Claude which parameter was absent, and it can issue a new call that fills it in. The vehicle is a `user` message holding a `tool_result` block with `is_error` set to `true`:

```json
{
  "role": "user",
  "content": [
    {
      "type": "tool_result",
      "tool_use_id": "toolu_01A09q90qw90lq917835lq9",
      "content": "Error: Missing required 'location' parameter",
      "is_error": true
    }
  ]
}
```